**Two loops that revolve around `stop_reason`**

Applications on the Claude Messages API often repeat a request until `stop_reason`, the field that explains why generation ended, takes a different value. Two common loops share that shape. Both appear here with the Anthropic Python SDK.

The tool loop repeats while Claude asks for tools. On `tool_use`, it runs them, records Claude's content as an assistant message, and records the results as a user message. `execute_tools` is the application's own function.

```python
messages = [{"role": "user", "content": user_query}]
while True:
    response = client.messages.create(
        model="claude-opus-5-6", max_tokens=1024, messages=messages, tools=tools
    )
    if response.stop_reason != "tool_use":
        break
    tool_results = execute_tools(response.content)
    messages.append({"role": "assistant", "content": response.content})
    messages.append({"role": "user", "content": tool_results})
```

Any other stop reason makes the response final. That exit rule is the reason the loop cannot serve async tools: such a call can still be running when a response with another stop reason arrives. Async tools need a dedicated async tool loop.

The continuation loop repeats while output is cut off at `max_tokens`. It has a ceiling on requests, and it rebuilds three messages each round: the original prompt, the accumulated text, and a request to go on.

```python
messages = [{"role": "user", "content": prompt}]
full_response = ""
for _ in range(3):  # max_attempts
    response = client.messages.create(
        model="claude-opus-5-6", messages=messages, max_tokens=4096
    )
    full_response += next(
        (block.text for block in response.content if block.type == "text"), ""
    )
    if response.stop_reason != "max_tokens":
        break
    messages = [
        {"role": "user", "content": prompt},
        {"role": "assistant", "content": full_response},
        {"role": "user", "content": "Please continue from where you left off."},
    ]
```

This second loop can lose text when the request enables Resumable Messages (beta), because `content` then omits the incomplete block. Such requests resume the turn through the Resumable Messages procedure.